**`settings.read` hooks in Claude Code mods**

`settings.read` hooks are hooks that a Claude Code mod can use to work with settings.

```
settings.read
```

These hooks now receive each settings layer, and they can rewrite the merged settings, which are the result of combining those layers. Because of these two abilities, a managed mod can make an organization's setting a ceiling, an upper limit on what the merged settings allow.